**Q: I posted to `/sessions/demo-1/messages`, but the streamed events show `session_id` as some long UUID. Is my session ID being ignored?**

It isn't being ignored; there are two IDs. In the hybrid server from the Claude Cookbook's "Hosting your agent" notebook, `demo-1` is your path ID, while the `session_id` inside streamed messages is a UUID that the Python Claude Agent SDK generated. You can't choose the SDK's ID. The server keeps a map from yours to the SDK's, learns the UUID from the first turn's ResultMessage, and passes it to `resume=` on follow-ups.

That UUID remains stable. In the notebook's run, `77597263-a169-4236-b3d4-8ec14f90fd2b` appeared on the first turn, on the follow-up, and again after a container restart, with the map persisted under the mounted `/data`. Keep using `demo-1` in your URLs.